**What exactly is the "completion executor" in the Anthropic Java SDK, and which of my code ends up on it?**

Every client has one. It starts async requests and processes their responses. When a call completes, it also runs the callbacks already chained onto that call's future with methods such as `thenApply`.

Three kinds of code run elsewhere:

- **Late callbacks.** One that you attach after the future has completed runs on the thread that attaches it.
- **`Async`-suffixed methods.** `thenApplyAsync` and similar methods don't use the completion executor.
- **Async stream handlers.** These run on the `streamHandlerExecutor`.

So the thread behind a plain `thenApply` depends on timing: the completion executor if the call was still pending when you chained it, and the attaching thread if it had already finished.